**MCP Roots: deprecation and migration**

Roots is a Deprecated feature of the Model Context Protocol (MCP) specification, meaning that it is still specified but scheduled for removal. SEP-2577 deprecated Roots in specification revision 2026-07-28. Its earliest removal is the first revision released on or after 2027-07-28, which marks eligibility only, and the actual removal may come later. The migration path from Roots is to pass directories or files via tool parameters, resource URIs, or server configuration.